**Two keys under one name for a ski-rental agent**

A ski-rental chain has a test key and a live key for its booking supplier, and the setup script saves both under the variable name `BOOKING_API_KEY` for the same user. The second save fails.

In Claude Managed Agents (beta), a vault is the collection of credentials tied to one end user, and every active credential in it needs a distinct key. For environment variable credentials that key is `secret_name`. For MCP credentials it is `mcp_server_url`. A create call that repeats an active key within the same vault returns a 409.

The script can give the second key its own name, such as `BOOKING_TEST_API_KEY`, or archive the first credential before reusing the name, since uniqueness applies among active credentials. Separate names use separate slots, and a vault holds no more than 20 credentials.